"Prompt evaluations" is a part of "Claude with Amazon Bedrock", a course on Claude Academy. It begins with a lesson on prompt evaluation and then presents a typical eval workflow, where "eval" is short for evaluation. The remaining lessons are on generating test datasets, running the eval, model-based grading and code-based grading. A quiz on prompt evaluations finishes the part.